**Q: My serializer sometimes emits `"configs": null`, sometimes `{}`, and sometimes drops the key. Does that change what `computer_toolset_20260801` does?**

All three mean the same thing. For the computer toolset in Claude's beta Messages API (`POST /v1/messages`), `configs` is optional, and an absent field, null and `{}` are equivalent.

The field holds sparse per-member overrides keyed by member name, where a member is one action of the computer tool family, such as `zoom` or `scroll`. Sparse means that you list only the members you want to change, and a member's defaults apply wherever its key is absent. In this entry only `zoom` is overridden, and every other member keeps its defaults:

```json
{
  "type": "computer_toolset_20260801",
  "configs": {"zoom": {"enabled": false}}
}
```